**How long an MCP client may keep a discovery response**

Developers who know HTTP Cache-Control max-age will recognize how a Model Context Protocol (MCP) server, on protocol version 2026-07-28, suggests a cache lifetime for its `server/discover` answer. The server supplies a duration in milliseconds during which the client MAY reuse the stored response before fetching it again. This duration is a hint, so caching is permitted and not demanded. It travels in the `DiscoverResult` object as `ttlMs`.